On Amazon Bedrock, Enterprise Frontier Safeguards (EFS) carries a restriction on the type of traffic it may be used for: do not use it for traffic that includes protected health information (PHI). The rule holds regardless of any Business Associate Agreement (BAA) that the organization has with its cloud provider. EFS on Bedrock is in beta, with access and setup going through AWS.